Decisions happen in conversations, so a search for what a team decided gives chat the most weight. Confirmations and announcements put email next, and meeting notes and decision logs place cloud storage third. A wiki, if decisions are documented there, and a task tracker, if decisions are captured in tasks, come last in that order. This ranking, meant for weighting and not for exclusion, is the decision-query priority in the source-management skill of Anthropic's Enterprise Search plugin.